A data engineer can't reach a new build server from Claude Desktop, although the administrator added it to the approved hosts in the admin console that morning.

The company sets `sshHostAllowlist`, which restricts SSH sessions to matching hosts, in both server-managed settings and managed settings on the computer. Claude Desktop v3.1623.0 or later requires a host to match each list, so the administrator must add the server to every list.

Both places should hold the same list, because users aren't always held to both:

- After each launch, until Desktop has fetched server-managed settings, it can allow any host if the computer has no list.
- A user signed in to another organization or a personal account doesn't get the server-managed list.
- With `managedSourcesBehavior` set to `"merge"` in the highest-ranked source, Desktop combines the lists and can allow a host that only one has.

An empty array matches no host, while an unset key restricts nothing.